**Q: I found a file called source-catalog.md in the regulatory-legal plugin. Is that the list of feeds it automatically watches for me?**

Not quite. The Regulatory Source Catalog (`source-catalog.md`) in Anthropic's claude-for-legal GitHub repository is a starting catalog for the plugin's reg-feed-watcher skill, and it works as a menu of options. The choice of which feeds to watch is made in the cold-start interview, the first-run setup that you launch with this command:

```
/regulatory-legal:cold-start-interview
```

The catalog's URLs were verified as of May 2026. It warns that feed URLs change, so if a configured feed stops returning results, you should verify its URL.